**Getting a `BetaOrganization` from Rust**

A Rust program that wants the organization record needs the endpoint `GET /v1/organizations/me`. With the Anthropic Rust SDK, the awaited result of that request is a value of type `BetaOrganization`. The operation belongs to the SDK's beta namespace, so the route to it begins at `client.beta()`, continues to `organization()`, and ends at `retrieve`, whose argument is an `OrganizationRetrieveParams`.

```text
accessor:  client.beta().organization()
method:    retrieve(OrganizationRetrieveParams)
returns:   BetaOrganization
```